# Decision guide: building and delivering a design system for Claude Desktop on 3P

A design system is the folder of brand files that Claude uses for designs and decks in Claude Desktop on third-party (3P), version 5.11492.0 or later. Two choices shape the work.

## Who needs it?

**Only you.** Any user can add a design system on one computer in Settings, and only that user can use it. To update it, choose the folder again or ask Claude.

**Your organization.** An admin sets it up as a plugin, and it reaches every user that the admin's settings reach. An update means publishing a new version and changing the commit in those settings.

The two kinds can coexist, and a user who has both chooses which one Claude uses.

## Who writes the files?

**Claude drafts them.** This route starts from existing brand material. Gather logos, fonts, guidelines, and any decks or code that show the brand well in one folder. Start a conversation from the home screen, add the folder with **Project or folder**, type `/`, pick **draft-design-system**, and describe what you want. Claude writes a new folder and reports its assumptions and what is missing.

**You write them.** Without the skill, you create `README.md`, `tokens.json`, and `tokens.css`. The `tokens.json` file must keep the structure of Anthropic's example, use each name only once, and express colors as hex, `rgb()`, `hsl()`, or `oklch()`.

## How the first choice affects `tokens.css`

For a folder added in Settings, Claude Desktop 6.6395.0 or later lets you skip `tokens.css` and generates it from `tokens.json`. It also replaces a `tokens.css` whose first comment says it was generated from `tokens.json`. A plugin gets no such shortcut and must always include `tokens.css`.